# What sandboxed commands can read under Claude Code's read block

The Claude Code setting `permissions.blockReadsOutsideWorkingDirectories` (v2.1.257 or later) makes Claude's file tools refuse reads outside the working directories. When sandboxing is on as well, the block extends to sandboxed commands, and it is built in two steps.

First, Claude Code closes the places where user files live. A sandboxed command loses read access to your home directory and to `/Users`, `/home`, `/root`, `/Volumes`, `/mnt`, `/media`, `/run/media`, and `/srv`.

Second, it re-opens what a session needs: the working directories, worktrees that Claude Code creates during the session, the session temp directory, and the parts of `~/.claude` that commands rely on, such as skills and plugins. Repository settings can't widen this list, since their `allowRead` and `allowWrite` entries don't count while the block is in force.

Git gets special handling. To keep your identity and settings, Claude Code re-opens `~/.gitconfig`, the `config`, `ignore`, and `attributes` files under `$XDG_CONFIG_HOME/git` (by default `~/.config/git`), and files that the global configuration names through `[include]`, `[includeIf]`, `core.excludesFile`, or `core.attributesFile`. The credential files `~/.git-credentials` and `$XDG_CONFIG_HOME/git/credentials` remain blocked. If the working directory is a linked git worktree, even one that Claude Code entered mid-session, the repository's common `.git` directory stays both readable and writable, so git continues to function.

Three conditions keep the block from reaching sandboxed commands: filesystem isolation is switched off through `sandbox.filesystem.disabled`, `allowManagedReadPathsOnly` is set, or the path of the directory where you started Claude Code contains a glob character such as `*`, `?`, or `[`. In all three, Claude's file tools go on enforcing the block.